A logistics dashboard calls Claude Managed Agents (beta) through a home-made HTTP wrapper that stamps `anthropic-beta: managed-agents-2026-04-01` on every request. To save carrier notes between sessions, the developer added a second beta value on top, and those new requests now fail with a 400.

The notes go into a memory store, which is persistent memory that survives across sessions, and memory store endpoints have their own beta header. They use `agent-memory-2026-07-22` instead of `managed-agents-2026-04-01`. Sending both on a memory store request returns a 400, which explains the symptom.

The wrapper should send only this beta header on memory store requests:

```
anthropic-beta: agent-memory-2026-07-22
```

Alternatively, the developer can use the Python or TypeScript SDK, where `client.beta.memory_stores.*` calls set that header automatically. Agent and session calls keep `managed-agents-2026-04-01`, which the SDK also adds by itself.